**Q: For Binder Gauntlet's refolding step, I should build MSAs for both the target and each designed binder, correct?**

Only for the target. The Binder Gauntlet guide recommends a multiple-sequence alignment for the target, in a3m format, because some structure predictors score the target side better when they have one. It says to build this alignment in advance, using the predictor's own tools.

The binder side is different: it is always a designed sequence with no alignment. The target alignment is listed as recommended, so a run of this Claude Code skill for de novo miniprotein binder design does not strictly require it.